**Q: I set up a little smoke test that pings Claude through every workspace we own. It fails with a 400 only where EFS is on. What did I do wrong?**

The test is your own request, and that is one cause of approval errors in a workspace with Enterprise Frontier Safeguards (EFS) on. A platform that offers EFS to its customers shouldn't send its own requests through that workspace, so take the workspace off the test's list.

To confirm, read `error.details.error_code` in the 400 response and look for an approval code such as `storage_not_approved`.

A separate cause produces the same kind of error: a request that doesn't carry an approved user profile ID. When a customer's request is the one refused, check that it includes such an ID.